**Cleaning up text written for older Claude models**

A Claude API application may still carry instructions, skills and tool descriptions that date from an earlier model generation. Reviewing that text is a route to a smaller input. The review can also go the other way, because a tool that was described too thinly may end up with a longer description. Since the edits may add tokens as well as remove them, measure their timing before assuming a gain. This review is called a prompt audit.